A research assistant has the graphics for a retailer's report bundled in one compressed file and asks what happens to them before any writing starts. Step 1a of the Task 5 (Report Assembly) workflow in Anthropic's initiating-coverage skill, part of the equity-research plugin in the anthropics/financial-services repository, covers it. Claude is told to locate `[Company]_Charts_[Date].zip`, the archive produced by Task 4, and extract it first. All contents go into a working directory such as `task4_charts/`. Claude then verifies two things: that 25-35 PNG files were extracted, and that `chart_index.txt` is present. The expected folder holds files such as `chart_01_stock_price.png` and `chart_02_revenue_growth.png`. These images are the charts that get embedded throughout the final Word report.